**Q: Does network egress survive the unified HIPAA configuration?**

Only in one case. Applying the unified HIPAA configuration to a Claude Enterprise organization turns network egress off unless an Owner accepted its terms and that acceptance is on record. To see which happened, open **Organization settings > Capabilities** and find **Allow network egress**. If it stayed on, review the rows under it, then change the ones you no longer want or turn the setting off. Those rows are used by Claude Code sessions in personal environments and by code execution in chat and Cowork. Network access can open an outbound path from cloud sessions, and your Business Associate Agreement (BAA) doesn't cover data that leaves that way.